**Session creation fixes the repository list**

Session creation in Claude Managed Agents (beta) is the point at which GitHub repositories are mounted, and they stay attached for the lifetime of that session. A running session lets you list its repository resources and rotate their authorization tokens. Changing which repositories are mounted is a different matter and requires creating a new session with the desired `resources` array.